**A slow computation in the sandbox gets cut off**

Code that Claude runs through the Claude API can't go on indefinitely. When programmatic tool calling is in use (tool version `code_execution_20260120` or later, and not available on Claude Haiku 4.5), a single REPL cell may take at most 90 seconds by the wall clock. Apart from that cell limit, any code execution tool call that overruns the maximum execution time ends with the error code `execution_time_exceeded`.